**This is my first Zoom Mail integration. It has to read, send, edit and delete emails. What are the permission strings called?**

They are granular OAuth scopes. The Zoom plugin in Anthropic's knowledge-work-plugins repository has a reference that lists these for the core Zoom Mail Messages endpoints:

| Action | Scope |
|---|---|
| Create a new email | `email:write:msg` |
| Get an email | `email:read:msg` |
| List emails from the mailbox | `email:read:list_msgs` |
| Send out an email | `email:write:send_msg` |
| Update an email | `email:write:modify_msg` |
| Delete an email | `email:delete:msg` |

Updating an email sits under `write` as `modify_msg`, unlike updating a draft, which uses `email:update:draft`. Each scope in the table is also listed with an `:admin` variant, such as `email:write:send_msg:admin`.